Mei works the IT help desk at an architecture firm. A developer writes in to say he followed the Azure instructions for Claude Code but cannot tell whether his sessions go to the firm's resource. So far he has been printing environment variables one at a time and comparing them with the onboarding email.

Claude Code has a direct check. Inside a running session, he types:

```
/status
```

When the Microsoft Foundry setup has taken effect, the API provider line shows `Microsoft Foundry`, along with the resource name or base URL that he configured. Mei asks him to compare that value with what the firm handed out, which is either the resource name set in `ANTHROPIC_FOUNDRY_RESOURCE` or the full address set in `ANTHROPIC_FOUNDRY_BASE_URL`.